**Q: So I added a read-deny covering my home folder in srt, and now `~/.npm/_logs` isn't writable any more, even though it worked before without me listing it. What happened?**

Anthropic Sandbox Runtime (srt) makes a few paths writable without any `allowWrite` entry: the child process's stdio, `/tmp/claude`, and, as a convenience, `~/.npm/_logs` and `~/.claude/debug`. Those last two are dropped when a `denyRead` entry covers them, which is what your home deny did. They are kept if an `allowRead` entry beneath that deny reopens them. To keep them writable under a home read-deny, list them explicitly in `allowWrite`:

```json
{
  "filesystem": {
    "denyRead": ["/Users"],
    "allowRead": ["."],
    "allowWrite": ["~/.npm/_logs", "~/.claude/debug"]
  }
}
```